Skiers open a trip-planning app to ask which lifts are running this weekend. The app gives Claude Opus 4.8 web search tools, yet the model frequently answers without searching. The system prompt never mentions the tools.

Claude Opus 4.8 tends to favor reasoning over tool calls. Raising the effort parameter is one way to get more tool use. The other is the prompt: it can state explicitly when and how the model should use its tools. For ignored web search tools, that means clearly describing why and how to search. The developer writes:

```text
Lift status and snow conditions change daily, so search the web before answering any question about them. Search by resort name and date, and base the answer on the results.
```

This instruction covers the reason, the trigger and the method, and it can be combined with a higher effort level.